**Checking pull requests for vulnerabilities with Claude Code**

To have the changes in a pull request examined for security vulnerabilities inside GitHub Actions, Anthropic published an action that relies on its Claude Code tool for deep semantic, context-aware analysis. That action is called Claude Code Security Reviewer, and it lives on GitHub at anthropics/claude-code-security-review. Anyone choosing a tool should know that its own README points elsewhere: it recommends the GitHub Action of the Claude Security plugin in place of this one.